`speed: "fast"` is the request setting for Claude's fast mode, and it survives a client-side fallback retry. Client-side fallback, which is in beta, is SDK middleware that responds to a refusal by sending your original Messages API request to the next model on your list. The setting travels with that request. If the fallback model has no fast mode, the retry can fail. Removing `speed: "fast"` from the retry resolves the problem.